The `notion` output preference in Anthropic's small-business plugin makes a skill create its deliverable as a Notion page, through the Notion connector, in the workspace location the owner chose. Creating a page counts as a write, so the skill names the destination before creating it and never overwrites an existing page. If Notion is not connected on a given run, the skill says so and falls back to the visual artifact, the plugin's house-style HTML page, rather than blocking the deliverable.